**I look after a live help widget where customers sit watching for the first words to appear. It runs with no thinking today. Safe to just flip it to Claude Sonnet 5.6?**

Test it before you switch. Chat and support are the workloads where testing comes first, because Claude Sonnet 5.6 can't disable thinking, thinking takes time, and replies can start later as a result. That delay is what your customers would notice.

For the trial, start at `low` effort and raise `max_tokens` by about 1,024, since thinking uses output tokens.

The advice differs for other code that ran without thinking. Classifiers, along with coding, agent and document workloads, are recommended to move to Claude Sonnet 5.6.